**`x-should-retry` and `retry-after` in the Anthropic Python SDK**

`x-should-retry` is a response header with the value `true` or `false`. When a Claude API response includes it, the Anthropic Python SDK uses the header, not the HTTP status code, to decide whether to retry the request. `retry-after` governs timing: the SDK waits as long as that header says before the next attempt. Otherwise it uses a short exponential backoff, meaning that the delay grows from one attempt to the next.